A meeting-minutes product for city sports clubs has two Anthropic organizations: one serves the clubs on the Claude API, and one covers the staff's own experiments. The company is expanding to Microsoft Foundry, and someone suggests keeping club records in the staff organization, or opening a third just for Foundry.

Both ideas should be dropped. The records are user profiles, whose IDs attribute requests to end customers. A company that serves end customers on the Claude API creates every profile in the organization that serves them there. A new organization per platform is the wrong place, and so is the one kept for internal usage.

Each club then has one user profile and one ID across the Claude API, Microsoft Foundry, Amazon Bedrock and Claude Models on Google Cloud (Google managed).